Nadia, a product manager, is rehearsing a demo of her team's terminal chatbot. She types a question, sees nothing for fifteen seconds, decides it has frozen and kills the program. She has now done this three times.

The chatbot is the Kotlin tutorial client for the Model Context Protocol (MCP), which connects Claude to a server that provides tools. Its first response might take up to 30 seconds to return, and that delay is normal. During the wait the server initializes, Claude processes the query, and tools are being executed. The process should not be interrupted in this initial period.

Subsequent responses are typically faster. Nadia can let the first question finish, and for the demo she can send one query before the audience arrives so that the slower first answer is behind her.